**`no matching` text in Claude Desktop SSH encryption errors**

`no matching key exchange` or `SSH key exchange`, shown in the details of a Claude Desktop SSH encryption warning or error, calls for adding a key exchange method to the SSH server. `no matching` followed by `host key`, `cipher` or `MAC` has a different fix: ask the server's administrator to update its SSH server. This text appears under **Details** in the warning or **View details** in the error. Quit and reopen Desktop after the change is made.